# Choosing a spend control for a team in Claude Enterprise

Claude Enterprise admins have three ways to limit spending below the organization level. The right one depends on how a team's money is allocated and how evenly its members use Claude.

**Choose a group spend limit when every member should have the same allowance.** One amount is set for the group, and each member gets that amount as an individual monthly limit. Set it at Organization settings > Usage > By group/tier, where the value is either a specific dollar amount or "Unlimited."

**Choose a pooled group budget when the team has a fixed budget but uneven usage.** A pool is one shared monthly amount that the whole group draws from. Each request is charged twice over: once against the member's own monthly limit and once against the group's pool. A member stops when the personal limit is spent, or when every pooled budget available to that member is used up. Usage can run slightly past a limit before it pauses. Treat the per-member limit as a guardrail instead of dividing the pool into equal shares.

**Choose user-level caps when needs differ sharply by role.** These caps apply to individual accounts. A developer who works in Claude Code daily has very different needs from a marketer who uses chat for copywriting. Define role-based tiers, such as light, standard and power, before rollout so that caps are assigned and adjusted consistently. Begin with conservative amounts, because raising a cap on request is easier than walking back an overage.

| Situation | Control |
|---|---|
| Same allowance for each person | Group spend limit |
| Fixed team budget, uneven use | Pooled group budget |
| Large differences between roles | User-level caps |